A developer at a freight company built a shipment-tracking map that renders inside Claude chats. She wants it to open beside the chat on its own, and in testing it does so only some of the time.

Her map is an MCP App, and each rendered instance of its UI is a view. On the web and in Claude Desktop, setting `preferredDisplayMode` to `fullscreen` in `_meta.ui` of the view's `ui://` resource asks Claude to open the view in the side panel without a click. That request is not a guarantee. The view stays in the conversation in cases such as these:

- The side panel shows something else.
- The user closed her connector's view earlier in the same conversation.
- The side panel can't open.
- The view doesn't support `fullscreen`.

She should check each case against her tests and keep the map usable when it appears inline.